# Comparing fallback credit coverage: one shared list and the Bedrock split

Fallback credit is a beta of the Messages API for developers who write their own retry after a refusal. The requests carry the `fallback-credit-2026-07-01` beta header, and the retry includes the `fallback_credit_token` returned with the refusal, which avoids paying to cache the conversation twice. The beta covers select models, and the selection depends on the platform.

Four platforms list the same ten models: the Claude API, Claude Models on Google Cloud (Anthropic managed), Claude Models on Google Cloud (Google managed), and Microsoft Foundry (hosted on Anthropic). Amazon Bedrock and Amazon Bedrock (bedrock-runtime) each list a subset, and no model appears under both.

| Model | The four shared-list platforms | Amazon Bedrock | bedrock-runtime |
| --- | --- | --- | --- |
| Claude Fable 5.2 | Yes | No | Yes |
| Claude Fable 5.1 | Yes | Yes | No |
| Claude Fable 5 | Yes | Yes | No |
| Claude Mythos 5.2 | Yes | No | No |
| Claude Mythos 5.1 | Yes | Yes | No |
| Claude Opus 5.6 | Yes | No | Yes |
| Claude Opus 5.5 | Yes | Yes | No |
| Claude Opus 5 | Yes | Yes | No |
| Claude Sonnet 5.6 | Yes | No | Yes |
| Claude Sonnet 5.5 | Yes | Yes | No |

Amazon Bedrock therefore has six models and bedrock-runtime has three. A developer who upgrades from Claude Opus 5.5 to Claude Opus 5.6 keeps fallback credit coverage on the Claude API with no platform change. On Bedrock, the same upgrade moves from a model listed under Amazon Bedrock to one listed under bedrock-runtime.

The Foundry entry in the shared list applies to the Anthropic-hosted offering. Microsoft Foundry (hosted on Azure) lists only Claude Opus 5.5, Claude Opus 5, Claude Sonnet 5.6 and Claude Sonnet 5.5.